`"tags": {}` on a Claude Compliance API local session (a session on a user's machine in a Claude Enterprise organization) has several possible causes. The latest retained Claude API call may simply have had no tags. It may instead have been made in a claude.ai project. The organization may not be eligible for tags, or it may use a customer-managed encryption key. An empty object therefore doesn't prove that the user left the session unlabeled.